**Q: I want the agent to start whenever a PR opens. I figure I point the event at a Claude Managed Agents webhook and it launches the run?**

The direction is reversed. Claude Managed Agents webhooks notify your app about session lifecycle, so they carry information from the platform to you. For event-driven runs, such as a PR opening, a customer signing up or an email arriving, the launch-your-agent interview guide has your own app make the call. Your webhook handler receives the event and then calls the Claude Managed Agents API, either by creating a session or by calling `deployments/run`. The guide covers this case in Q5, "Cadence", alongside on-demand sessions and scheduled deployments.